Thinking settings, tool definitions, system prompt and model choice all carry over from an application's summary request into the call that writes the summary. To know how a given summary was produced on the Claude API, look at those four parts of the request that included `"compaction": {"type": "summarize"}`. This inheritance is how on-demand compaction, in beta under `compact-2026-09-04`, is configured. The system prompt and tools should match those used in the rest of the conversation.